Custom instructions, in the configuration of @Claude (the agent that responds when tagged in a connected chat surface), are free text appended to Claude's system prompt for sessions under a given agent, agent scope or profile. The `config-guide` skill of the claude-tag-troubleshoot plugin lists four places where they can be set: the org-level agent, a workspace agent scope, a channel agent scope, and an identity profile. On an identity profile the text takes the form of an instructions addendum.